**Detaching versus `/stop`**

Detaching never stops a Claude Code background session. `←`, `Ctrl+Z`, `/exit`, double `Ctrl+C` and double `Ctrl+D` all leave it running. If a `/loop` is waiting for its next iteration when you detach, the loop keeps running and that iteration starts on schedule without you. To end the session from inside it, run `/stop`. Background sessions appear as rows in agent view, the research-preview screen opened with `claude agents`.